After a prospecting run, a business owner gets a single paragraph that accounts for the work. It reports the findings of the market research, the size of the prospect list and the way it was assembled, the count of drafted messages against sent ones with their recipients, the entries made in the CRM, and the items awaiting the owner. Claude writes this recap at the end of grow-pipeline, a skill in Anthropic's small-business plugin.